A streamed Claude Messages API response begins with a `Message` object that has no content yet, delivered in the `message_start` event. The content itself comes next, as a series of content blocks. After the blocks, top-level changes to the final `Message` are reported, and there can be more than one such report; these are `message_delta` events. The last step, which marks the end of the response, is `message_stop`.